An engineering lead is writing a short summary of an add-on for her team's coding agent. She wants to say what it covers and how many separate abilities it includes, but she has found two different numbers on the same page and isn't sure which to report.

The add-on is the Bright Data plugin for Claude Code, and the abilities are called skills. Its listing in the Claude marketplace does give two counts: the description says that the plugin provides 9 skills, while the tagline says "7 skills". An accurate summary mentions both numbers and where each appears. The coverage is easier to state. The skills span web scraping, search, structured data feeds, a guided scraper builder and access to MCP tools, of which the listing counts 60+.